Producing a financial report can involve calling APIs to research, saving the data to the filesystem, running Python analysis on it, and drawing the results together into insights. Anthropic points out that an agent can do all of this through code, with bash and a filesystem as its scaffolding. The agent in this January 2026 example is Claude Code, which Anthropic presents as both a coding agent and a general-purpose one that works through code.